The rollout plan for a sports league's fixtures tool has a line that reads "no login step for staff". The developer wants all 200 employees connected automatically the first time they ask Claude about a match. The tool server is reached through an MCP tunnel in Claude Enterprise.

That line has to change. Auto-connect with Enterprise Managed Auth doesn't work through a tunnel, so each member signs in to the MCP server with OAuth.

The developer adds a sign-in step for every member to the rollout instructions. If the OAuth authorization server has a route on the tunnel, that route counts toward the tunnel's maximum of 100 routes, along with the route for the fixtures server itself.